**Edited a schedule after the backup. Which version wins?**

*On Monday we backed up self-hosted Claude Managed Agents 0.20.0. On Wednesday a teammate changed one scheduled deployment's timing and archived another. If we restore Monday's backup, what runs?*

Monday's version runs. After a database restore, scheduled deployments follow the schedules stored in the backup, no matter whether someone archived, paused, or edited them afterward. In your case the edited deployment is back on its Monday timing, and the one archived on Wednesday is scheduled again. A backup from 0.20.0 or later can hold work like this that restarts as soon as a server does, so the fix comes before startup: pause all scheduled deployments in the restored database, and keep the list of IDs that you paused.